**I inherited a Java project on Claude Managed Agents and the previous developer left no notes on environments. How can I find out what exists and then inspect one?**

The Anthropic Java SDK has two lookup calls on `client.beta().environments()`, part of the beta Managed Agents API. Start with `list()`, which needs no argument and lists the environments. Once you know the ID of the one you care about (environment IDs begin with `env_`), `retrieve(...)` fetches that single environment:

```java
var client = AnthropicOkHttpClient.fromEnv();

var environments = client.beta().environments().list();

// environment: an environment object whose ID you have
var env = client.beta().environments().retrieve(environment.id());
```

In short, `list` suits the case where you have no ID yet, and `retrieve` suits the case where you do.